A freelance developer's Python agent runs the first lookup Claude asks for and ignores the rest of the reply. His reports keep missing most of the people they should cover.

With traditional tool calling on the Claude API, one response can hold several `tool_use` blocks, each a separate request to run a tool. In the baseline run of the Claude Cookbook's Programmatic Tool Calling tutorial (November 24, 2025), `claude-sonnet-4-6` returned 9 content blocks in a single response: one text block, then eight `get_expenses` calls. His loop needs to visit every block, collect the results, and send them back together in one user message. Here `response` comes from the Python SDK's `client.beta.messages.create`, and `tool_functions` maps tool names to Python functions:

```python
from anthropic.types import ToolUseBlock
from anthropic.types.beta import BetaToolUseBlock

messages.append({"role": "assistant", "content": response.content})
tool_results = []
for block in response.content:
    if isinstance(block, (BetaToolUseBlock, ToolUseBlock)):
        result = tool_functions[block.name](**block.input)
        tool_results.append({
            "type": "tool_result",
            "tool_use_id": block.id,
            "content": str(result),
        })
messages.append({"role": "user", "content": tool_results})
```